A help-desk lead named Tunde Bakare assumed that once staff logged in with their company account to fetch their Claude Desktop settings, that same login would also let them talk to the model. He wrote the rollout email on that basis.

The email needs revising. His company's bootstrap server, the endpoint that returns each user's configuration, uses a separate identity provider with PKCE. In that mode, authentication for inference is independent of the bootstrap sign-in. How users authenticate for inference depends on what the bootstrap response provisions: gateway SSO, Google Cloud's Agent Platform, Amazon Bedrock, Microsoft Foundry, Claude Platform on AWS, or Claude Models on Google Cloud (Anthropic managed).

Tunde should ask the team that runs the server which provider its response sets, then describe the inference authentication of that provider as its own matter, apart from the configuration sign-in.